The bucket's own lifecycle rules are the deletion mechanism for Sealed Safety Data when Google Cloud Storage serves as customer-owned storage for Enterprise Frontier Safeguards (EFS, beta). Sealed Safety Data consists of prompts, responses, and model reasoning encrypted in Anthropic's format. The rules act on object age: each object is deleted after it's 28 days old. Permanent removal follows at least a day after that deletion.